A customer support dashboard shows which Claude model wrote each reply. Since the team let the API hand declined tickets to a second model, the dashboard has been wrong, because it logs the model that was requested.

With server-side fallback (beta `server-side-fallback-2026-07-01`, Messages API), two checks on the response settle it. First, an entry of type `fallback_message` in `usage.iterations` means that a fallback model ran. Second, that model answered when `stop_reason` isn't `refusal`. In that case the top-level `model` field, read as `response.model` in the Python SDK, holds the fallback model's ID.

This trimmed response shows a fallback that answered, with `FALLBACK_MODEL_ID` standing for its ID:

```json
{
  "model": "FALLBACK_MODEL_ID",
  "stop_reason": "end_turn",
  "usage": {
    "iterations": [
      { "type": "message", "model": "claude-opus-5-5" },
      { "type": "fallback_message", "model": "FALLBACK_MODEL_ID" }
    ]
  }
}
```